A power utility's security director reasons that running part of the grid should qualify her monitoring team for the highest level of Claude access. Operating critical infrastructure doesn't by itself qualify an organization. In Anthropic's Cyber Verification Program (CVP), Specialized Access is for organizations specifically focused on red teaming systemically important infrastructure, and most critical infrastructure organizations working on defense don't need it. Defense Access suits most operators like hers. A team that does run authorized, high-risk offensive tests on such systems must show that it is authorized to test them and detail the activities it can't accomplish under Red Team Access. Anthropic reviews every Specialized Access application in depth in collaboration with the US government. The tier is limited to organizations on Enterprise or the API, with up to 25 approved users.